Priyanka is building an internal admin screen for a Claude Enterprise retailer. She has sketched a dropdown for choosing how plugins from the company's marketplace get installed, with a "clear" button beside it.

Her dropdown should map to the body parameter `default_installation_preference` of the Claude API's Update Plugin Marketplace endpoint. Its type is `PluginInstallationPreference`, and it takes one of four values: `required`, `auto_install`, `available` or `not_available`.

```json
{"default_installation_preference": "required"}
```

The "clear" button has to go. After a default has been set on a marketplace, it can be switched to another value but never removed. Priyanka's screen sends the chosen value to `POST /v1/organizations/plugin_marketplaces/{marketplace_id}`, and it becomes the organization-wide setting of every Plugin there that lacks its own. The Plugins API is limited to Claude Enterprise organizations and is unavailable to Claude Platform (Claude Console) organizations or where HIPAA readiness is enabled.